Three entry points launch the pairing adviser at a cheese shop: the website, an in-store tablet and a weekly email job. Each carries its own copy of the model name, instructions and tool list, and the tablet's copy is now two edits behind.

Claude Managed Agents (beta) removes the copies. The developer creates one agent, a reusable, versioned resource that defines persona and capabilities by bundling the model, system prompt, tools, MCP servers and skills. With `client` as the Python SDK client:

```python
agent = client.beta.agents.create(
    name="Cheese Pairing Adviser",
    model="claude-opus-5-6",
    system="You are a friendly cheesemonger.",
)
```

The response includes an `id` that looks like `agent_01HqR2k7vXbZ9mNpL3wYcT8f`. The website, tablet and email job each reference that ID whenever they start a session, and none of them restates the configuration.